`GET /v1/skills/{id}/versions` is the List Versions operation in the Claude Platform Skills API. It lists the versions belonging to one skill, selected by the ID in the `{id}` segment. Using `skill_abc123` as the ID gives this request line:

```
GET /v1/skills/skill_abc123/versions
```

`POST` on the same path creates a version. Adding a `{version}` segment to the end turns the `GET` request into Get Version, which retrieves one version.